**Comparison: Zoom Webinar Read Scopes and Write Scopes, Area by Area**

Zoom's classic OAuth scopes are named permissions, each associated with a set of APIs. The table below follows the classic scopes reference in the oauth skill of the partner-built Zoom plugin, found in Anthropic's knowledge-work-plugins repository. It sets the current-webinar APIs of the read pair beside the APIs of the write pair.

| Area | `webinar:read` and `webinar:read:admin` | `webinar:write` and `webinar:write:admin` |
|---|---|---|
| Webinar | List webinars; Get a webinar; Get webinar's token; Get webinar tracking sources | Create, Update and Delete a webinar; Update webinar status; Create webinar's invite links; Delete a live webinar message |
| Templates | List webinar templates | Create a webinar template |
| Registration | List webinar registrants; Get a webinar registrant; List registration questions | Add a webinar registrant; Delete a webinar registrant; Update registrant's status; Perform batch registration; Update registration questions |
| Panelists | List panelists | Add panelists; Remove a panelist; Remove all panelists |
| Polls | List a webinar's polls; Get a webinar poll | Create, update and delete a poll |
| Survey | Get a webinar survey | Update and delete a survey |
| Branding | Get webinar's session branding | Create, update and delete name tags; upload and delete the wallpaper; upload, delete and set the default virtual background |
| Live stream | Get live stream details | Update a live stream; Update live stream status |

Two contrasts stand out. Polls have a create API under the write scopes, while the survey has only update and delete. Branding has a single API on the read side and eight on the write side: three for name tags, two for the wallpaper and three for virtual backgrounds.